# Worked example: watching zTscoder.exe until a Zoom recording is ready

Suppose a Windows app built on the Zoom Meeting SDK wants to upload a local recording after it ends. The Zoom plugin's guide in `anthropics/knowledge-work-plugins` says that Zoom converts the recording to MP4 with `zTscoder.exe` after `StopRecording()`, and that the app can monitor this encoder process.

The first piece is a helper that reports whether a named process exists. It needs `<windows.h>` and `<tlhelp32.h>`, takes a process snapshot, and walks the entries comparing `szExeFile` with the name. Once the snapshot is open, every exit closes the handle.

```cpp
#include <windows.h>
#include <tlhelp32.h>

bool IsProcessRunning(const std::wstring& processName) {
    PROCESSENTRY32 entry;
    entry.dwSize = sizeof(entry);

    HANDLE snapshot = CreateToolhelp32Snapshot(TH32CS_SNAPPROCESS, 0);
    if (snapshot == INVALID_HANDLE_VALUE) return false;

    if (!Process32First(snapshot, &entry)) {
        CloseHandle(snapshot);
        return false;
    }

    do {
        if (std::wstring(entry.szExeFile) == processName) {
            CloseHandle(snapshot);
            return true;
        }
    } while (Process32Next(snapshot, &entry));

    CloseHandle(snapshot);
    return false;
}
```

The second piece, `monitorEncoder()`, keeps two flags that both begin as false:

```cpp
const std::wstring encoderProcess = L"zTscoder.exe";

if (IsProcessRunning(encoderProcess)) {
    encoderHasStarted = true;
}
if (encoderHasStarted && !IsProcessRunning(encoderProcess)) {
    encoderFinished = true;
    uploadRecording();
}
```

Consider three successive calls. On the first, the encoder has not yet been seen, so both flags stay false. On the second, `zTscoder.exe` is running, so `encoderHasStarted` turns true while the finish test fails. On the third, the process has exited after being observed, so `encoderFinished` turns true and the file can be uploaded or moved.